The equity research plugin, built by Anthropic for Cowork, accelerates research workflows according to Anthropic's description. It does so in three ways: parsing earnings transcripts, updating financial models with new guidance and drafting research notes. The plugin is one of five Anthropic-developed finance plugins and can be found in Anthropic's public finance plugin repository.